`GET /v1/compliance/apps/sessions/remote/{claude_remote_session_id}/messages` is the Claude Compliance API endpoint titled "Retrieve remote session messages". It returns the transcript of a single remote session. The path parameter `claude_remote_session_id` identifies which session's transcript comes back, so each call covers one session.

```
GET /v1/compliance/apps/sessions/remote/{claude_remote_session_id}/messages
```